The clinical-trial-protocol skill in the anthropics/healthcare GitHub repository defines a final output for each of its two working modes. In Research Only mode, it tells Claude to display the research summary location and offer to continue with the full protocol. In Full Protocol mode, Claude is to congratulate the user and display the protocol location and next steps. The final output also includes a reminder of the skill's disclaimers.